**Do I still have to watch each Claude Code agent while it works, or can I leave them alone?**

You can leave them running. Agent view, the session manager Anthropic added to Claude Code in May 2026, lets you kick off new agents, send them to the background, and jump in only when Claude needs you. The view shows at a glance three kinds of state: agents that are waiting on you, agents that are still working, and agents that are done. Anthropic's stated aim is to make it easy to steer many agents at once from that one list.